# Decision guide: where to declare an MCP server for the Claude Agent SDK

A Model Context Protocol (MCP) server supplies external tools to an agent. Adding one to a Claude Agent SDK application involves two choices.

**How does the server run?** It can be a local process, an endpoint reached over HTTP, or code executing within your SDK application itself.

**Where is it configured?**

| | In code | In a file |
| :- | :- | :- |
| Location | The `query()` call | `.mcp.json` at the project root |
| Setting | `mcpServers` (TypeScript), `mcp_servers` on `ClaudeAgentOptions` (Python) | A top-level `mcpServers` object |
| Requirement | None beyond the option | The `project` setting source must be enabled |

Pick the file when the server definition should live with the project:

```json
{
  "mcpServers": {
    "filesystem": {
      "command": "npx",
      "args": ["-y", "@modelcontextprotocol/server-filesystem", "/Users/me/projects"]
    }
  }
}
```

With default `query()` options it loads on its own. If you set `settingSources` yourself, leave `"project"` in it, or the file is not read.

Pick code when the opening turn depends on the tools, because file-based servers can get a much shorter wait. Suppose `options.mcpServers` holds no stdio, HTTP, or SSE server, and a server from a settings file or plugin has no cached tool list and isn't the provider of the `permissionPromptToolName` tool. The first turn gives it at most 2 seconds in any of three situations: tool search is off, the model doesn't have tool search, or `ANTHROPIC_BASE_URL` points at a gateway with `ENABLE_TOOL_SEARCH` left unset. Outside those situations, the 2 seconds go only to servers that set `alwaysLoad: true` and to named servers, such as one whose tools are listed in `allowedTools` (naming had no effect on this wait before v2.1.284). The turn starts without waiting for any other server.